**Briefing: audio, sharing and participant state in the Zoom Video SDK for Windows**

This briefing is for developers building in-session controls. It rests on the Windows API reference that ships with the Zoom plugin for Claude in Anthropic's knowledge-work-plugins repository.

**Where controls come from.** The SDK's top object, `IZoomVideoSDK`, supplies one helper per feature. Mic and speaker control comes from `getAudioHelper()`, and screen sharing from `getShareHelper()`. The others are `getVideoHelper()` for camera and video, `getChatHelper()` for chat messaging, `getUserHelper()` for user management, `getRecordingHelper()` for cloud recording, and `getCmdChannel()`, which returns an `IZoomVideoSDKCmdChannel*` for custom signaling.

**Audio.** `IZoomVideoSDKAudioHelper` connects with `startAudio()` and disconnects with `stopAudio()`. Muting takes a user as its argument: `muteAudio(user)` and `unmuteAudio(user)`. Available devices come from `getMicList()` and `getSpeakerList()`, and a choice is made with `selectMic(deviceId, name)` or `selectSpeaker(deviceId, name)`.

**Sharing.** `IZoomVideoSDKShareHelper` offers `startShareScreen(monitorId)` for a monitor and `startShareWindow(hwnd)` for a window, identified by its handle. `stopShare()` ends the share and `lockShare(lock)` locks sharing. Two queries return a `bool`: `isShareLocked()` reports whether sharing is locked, and `isOtherSharing()` whether someone else is sharing.

**Participants.** An `IZoomVideoSDKUser` stands for one participant and arrives from `session->getMyself()`, where `session` is the `IZoomVideoSDKSession*`, or from callbacks. Identity comes from `getUserID()` and `getUserName()`, the latter being the display name. Roles come from `isHost()` and `isManager()`. For state, `getAudioStatus()` returns a `ZoomVideoSDKAudioStatus` with the audio mute state, and `getVideoStatus()` returns a `ZoomVideoSDKVideoStatus` with video on or off.